**Can Claude mock up app screens that I can tweak by hand? Where would I start?**

Yes, use Claude Design. It lays out screens, flows, prototypes and visuals as artboards, works in your design system, and lets you edit those artboards by hand. Three starting points exist: a conversation with Claude, your list of artifacts (the work products Claude has made in your conversations), or the Design entry in the sidebar if you have it. Besides editing directly, you can ask Claude to change the design for you. If you're on an Enterprise plan, an organization Owner chooses which artifact kinds, Claude Design among them, are turned on.